**Decision guide: which Claude Enterprise record answers the request?**

Claude Enterprise offers several records that are easy to confuse. Start from what the requester wants to learn.

**"What was said or shared in this conversation?"** Use the Compliance API. It is the content-carrying record, with activity feed events, chat data, and file content. For Claude chat it is generally available on Enterprise plans, with Public Sector organizations excluded, and it is also generally available for Claude Platform customers. If the requester goes on to ask whether this record meets a particular law or regulation, that judgment belongs to the organization's legal and compliance owners.

**"Who did what, and when?"** Audit logs answer this. They record admin and member actions as events and are metadata-only, containing no prompts and no completions. That makes them the wrong answer whenever someone asks for content. Since the Compliance API includes audit log events as well, a single record can serve both kinds of question.

**"Can we pull all of our organization's data?"** A full data export does this. It is a separate capability held by the Primary Owner role, and it retrieves the organization's data wholesale instead of supporting case-by-case review.

**"How are the Claude surfaces being used, and how are they performing?"** OpenTelemetry export sends usage patterns and performance data to the observability stack the organization runs. Setting it up is optional. On some surfaces the telemetry also contains conversation content, but it should not be treated as the content record; a content question still goes to the Compliance API.